Where a Claude model is hosted on Microsoft Foundry affects whether it is listed for system instructions appended mid-conversation. Claude Opus 5.6, Claude Fable (5.2, 5.1, 5) and Claude Mythos (5.2, 5.1, 5) are listed only under hosting on Anthropic. Claude Opus 5.5, 5 and 4.8, Claude Sonnet 5.6 and 5.5, and Claude Haiku 5.5 appear under both options, and they make up the whole Messages API list for mid-conversation system messages on Microsoft Foundry (hosted on Azure).